**Hundreds of chunks and one question**

Marisa runs operations for a regional bus company. Her developer has split the annual report into small passages so that Claude can answer staff questions about it. The passages now sit in a list, and nobody has decided which of them should go to Claude when a question arrives.

This is the retrieval step of a RAG (retrieval-augmented generation) pipeline. After text chunks are extracted from a document, the next job is to find the chunks most relevant to the user's question. It is essentially a search problem: the system looks through all the chunks and identifies those that relate to what the person is asking. The selected chunks then go into the prompt for Claude together with the question. The most common way to make that selection is semantic search, which compares numerical representations of meaning called text embeddings.